**Annotated price card: Claude Fable 5.1 and Claude Fable 5.2 with prompt caching**

Amounts are USD per million tokens on the Claude API. A cache write stores a prompt prefix for 5 minutes or 1 hour, and a cache read reuses it.

| | Claude Fable 5.1 (launch prices) | Claude Fable 5.2 (list prices) |
| --- | --- | --- |
| Input | $10 | $8 |
| 5-minute cache write | $12.50 | $10 |
| 1-hour cache write | $20 | $16 |
| Cache read | $0.25 | $0.20 |
| Output | $50 | $40 |

**Note 1, reads.** Claude Fable 5.1 reads its cache at 0.025x the input price. Read prices differ by model, so don't carry this ratio over to another model without checking it.

**Note 2, the 1-hour premium.** A session that never pauses pays more for 1-hour writes and gains nothing from them. In Anthropic's 20-issue triage job without pauses, the 1-hour cache was the dearest choice: $3.09 per session on Claude Fable 5.1, where the 5-minute cache cost $2.42, and $2.66 on Claude Fable 5.2, where it cost $2.18.

**Note 3, keep-alive.** A `max_tokens: 0` request that re-reads the prefix keeps the 5-minute cache warm. Without pauses, that setting cost $2.29 and $2.23 on the two models. On Claude Fable 5.1, such re-reads added up to less than the 1-hour write premium, except with 45-minute pauses, where they cost more.

**Note 4, break-even.** On Claude Fable 5.1 and that triage job, the 5-minute and 1-hour durations cost the same at 3.1% of turns paused.

**Note 5, effort.** Claude Fable 5.2 runs at `high` effort by default on the Messages API.